A support engineer at a tutoring platform keeps getting tickets: a button in the Zoom-powered desktop app works for some tutors and breaks for others. One possible explanation appears in the Zoom plugin for Claude, whose troubleshooting notes for the Electron Meeting SDK observe that multiple module docs carry "not supported" notes that depend on the platform, the account or the meeting context. A feature available in one setting may therefore be unavailable in another. The plugin recommends gating feature use with runtime capability checks, which means testing whether a feature is available while the app is running before using it, and failing gracefully when it is not. The engineer can ask the developers to add those checks so unsupported features stop cleanly.